A youth soccer league's scheduling app needs fixtures back from Claude in a fixed shape that its calendar can import. Its old trick was to start Claude's answer itself, placing a first line in a final assistant message, a technique known as prefill. Claude 4.6 and later models and Claude Mythos Preview reject that with a 400 `invalid_request_error`.

Three replacements exist on the Claude API for shaping output on those models:

- Instructions in the system prompt that describe the wanted format.
- The `output_config.format` setting.
- Structured outputs, on models that support them.

Whichever one the league's developer picks, the half-written assistant turn is deleted, and the conversation sent to the model finishes on a user message, such as the request for next month's fixtures.